**Q: My CEO thinks we should put AI into every department at once so nobody falls behind. Is that the approach Anthropic recommends?**

No. Anthropic's Enterprise AI Transformation Guide advises against trying to transform everything simultaneously. Its position is that successful AI transformation begins with a few clear pilot projects aligned to business objectives. The task is to identify where AI delivers the greatest impact and to justify the investment required. Each business function presents its own opportunities, and the guide says these depend on two things: your company's current pain points and the potential for sustained improvement. The key, according to the guide, is finding where AI can deliver meaningful improvement and starting there.